Priya, a student, forked an open-source charting library on GitHub and sent her first fix. One check on her pull request stayed pending, and she couldn't work out who it was waiting for. She asked a classmate to look at the change, hoping that would move things along.

The check is Claude Approvals, which reports who still has to approve a pull request according to the repository's policy file, `.claude/approvals.yml`. On a pull request from a fork, Claude Approvals can wait for a maintainer. A maintainer here means someone with write access to the repository, and Priya's classmate has none.

Her next step is to read the title beside the check's name at the bottom of the **Conversation** tab, open the check's summary if she needs the cause, and ask a person with write access to take up the pull request.